**Five mistaken beliefs about scheduled deployments**

In self-hosted Claude Managed Agents, a scheduled deployment starts an agent in a new session at set times. Operators often assume the following, and each assumption is wrong.

**"It saved, so it will run."** Saving proves little. Suppose Priya signs in and creates a scheduled deployment whose runs need a skill owned by Tomas. The server stores it and then refuses every run. The same happens with another person's subagent or memory store when the deployment was created with a person's sign-in.

**"The run succeeded, so the job is done."** Success is recorded the moment the session starts. A model call can fail afterward without changing that result, so read the session history to see whether the agent finished.

**"A missing vault costs one run."** When something the schedule uses is archived or missing, the server refuses that run and also pauses the schedule. List the runs that have errors with the server API key, and work from each error.

**"An administrator can unpause it."** Administrators can read, pause or archive anyone's scheduled deployment. Updating it, unpausing it and running it manually belong to its creator alone.

**"Archived means gone for good."** Restoring the server from a backup undoes the pauses and archives made after that backup was taken, so those schedules can begin running again. Pause the restored schedules first, and start a server only afterward.